**Briefing: Strava in the Claude marketplace**

Strava has a listing in the Claude marketplace on claude.com, at https://claude.com/marketplace/plugins/strava. Its one-line description reads "Analyze, summarize, and explore your Strava data", and a link labeled "Add to Claude" is how a user adds it.

*What it is for.* The listing tells users that they will be able to ask questions about their Strava performance. It proposes three uses: helping to spot patterns in training, suggesting improvements, and cheering the user on. These are offered as examples, not as a closed set, since the sentence ends with "or whatever else you can dream up."

*What it includes.* Under the heading "Tools", the Strava listing names eight items. Their names follow a few patterns:

| Name pattern | Tools |
|---|---|
| Begins with `get_athlete_` | `get_athlete_profile`, `get_athlete_zones` |
| Begins with `get_activity_` | `get_activity_streams`, `get_activity_performance` |
| Other names beginning with `get_` | `get_club_info`, `get_gear` |
| Begins with `list_` | `list_activities` |
| Single word | `health` |

Six of the eight names start with `get_`. The two exceptions are `list_activities` and `health`, and `health` is the first tool in the listing's own order. The grouping in the table is by name alone; the listing presents all eight as one flat list.